`tags.claude_apps` can be `null` for reasons that lie with the app or with how usage was recorded. The field holds chat and session tag values in Claude Platform's Usage and Cost Analytics API (beta header `analytics-usage-cost-2026-08-24`). Three such cases are expected:

- The usage came from an app where members can't set tags.
- The chat or session was tagged, but the app didn't send the tag with some of its usage.
- The usage occurred in a project, yet no project was recorded for it.

All three hold even if the tag is required.